**Business customers who use Fable models through another product**

A business that uses Claude Fable 5, Fable 5.1, or Fable 5.2 through a product built on Claude may be offered zero data retention (ZDR) by that product. Several conditions apply: the product must be one of the certain products able to extend the option, it does so under terms agreed with Anthropic, and the business customer must be eligible. Broader product support is something Anthropic is working on over time. The option belongs to the limited-time ZDR arrangement that leads toward Enterprise Frontier Safeguards (EFS).